To see each member's effective spend limit and period-to-date spend from the command line, a Claude Enterprise organization can send a short curl command with two headers, no request body and no query string:

```bash
curl https://api.anthropic.com/v1/organizations/spend_limits/effective -H 'anthropic-version: 2026-10-21' -H "Authorization: Bearer $ANTHROPIC_API_KEY"
```

This GET call is the Claude API's List Effective Spend Limits endpoint. All of its query parameters are optional, and Claude Console organizations are not supported.